Lucas, a scheduling coordinator, belongs to a HIPAA-ready organization on claude.ai. After his team adopted Claude Desktop on third-party (3P), he tried to bring over his chats by signing in, then planned to download them from the website and load the file instead.

Neither route works for members of a HIPAA-ready organization. The **Import from Claude** wizard offers two ways to import claude.ai chats and projects in its first step, signing in to claude.ai or choosing a downloaded file, and both need member data export. That workspace setting can't be turned on in a HIPAA-ready organization. Lucas may still have one option. If his administrator hasn't set `allowedOrganizationUuids`, the list of permitted claude.ai organizations under `claudeAiImport`, he can skip the **Chats** step and use the second step, **Claude & Code**, to import tasks and Code sessions already on his computer.